A 1M-token context window does not hold the same amount of text on every Claude model. On Claude Opus 4.6 and other models older than Claude Opus 4.7, it fits around 750k words. The newer figure is roughly 555k words, or 2.5M Unicode characters, so identical text consumes more tokens. The cause of the difference is the current Claude tokenizer, which arrived with Claude Opus 4.7.